Monthly recaps in Claude, the usage summaries on the Reflect page for Free, Pro, Max and Ultra plans, are saved after they are generated. Each one stays stored until you delete it, until a chat or session that it used is deleted, or until you delete your account. A new recap can also replace or remove the stored one that covers the same months. In some cases, a recap can stay stored for longer.